**Talking to an agent that is still busy**

No idle state is needed before passing a user's words to the agent in Claude Managed Agents sessions with async tools (beta). The response time is open, however: it may come before the scripts finish, the agent may get to the message later, or the reply may wait for a script's output. A few cases still lead to a rejection from the API, but `requires_action` by itself isn't one of them. The event to send is `user.message`.